Each month a developer relations writer compiles an internal digest of tool updates, sorted by product area, platform and audience. He reaches the news that Claude's coding workspace can take custom colors and backdrops, and he needs to know where Anthropic itself places it.

The Claude changelog labels the entry "Theme Claude Code on desktop" in three fields. The feature is Plugins, the surface is Desktop, and the department is Engineering. The update lets mods, which could already change what Claude Code does, also change how the Code tab in the Claude desktop app looks. To follow Anthropic's labels, he enters Plugins as the product area, Desktop as the platform and Engineering as the audience column in his digest.